"Which beers are pouring tonight?" is the question a brewery's taproom kiosk has to answer. Its C# code keeps the function's description in one file and a long `switch` that dispatches calls in another, and the two keep drifting apart.

In the C# SDK's beta tool runner, a `BetaRunnableTool` holds both halves. `Definition` is a `BetaTool` describing the function to Claude, and `Run` is the async delegate that executes it, reading arguments from `toolUse.Input`.

```csharp
var tapListTool = new BetaRunnableTool
{
    Name = "get_tap_list",
    Definition = new BetaTool
    {
        Name = "get_tap_list",
        Description = "List the beers on tap at a given location.",
        InputSchema = new InputSchema
        {
            Properties = new Dictionary<string, JsonElement>
            {
                ["location"] = JsonSerializer.SerializeToElement(new { type = "string" }),
            },
            Required = ["location"],
        },
    },
    Run = async (toolUse, cancellationToken) =>
        await LoadTapList(toolUse.Input["location"].GetString()!, cancellationToken),
};
```

`LoadTapList` is the kiosk's own method. `Properties` lists the arguments, and `Required` names those that must be present.